**`VectorDB`: the embedding store for schema retrieval**

`VectorDB` is a simple Python class built in the Claude Cookbook guide "Text to SQL with Claude" (September 23, 2024) to support Retrieval Augmented Generation (RAG) over a database schema, that is, retrieving the schema details relevant to a question. It relies on VoyageAI embedding models, which turn text into numeric vectors. The constructor creates the VoyageAI client from the `VOYAGE_API_KEY` environment variable, and the class passes `model="voyage-2"` whenever it embeds text.

```python
class VectorDB:
    def __init__(self, db_path="./data/vector_db.pkl"):
        self.client = voyageai.Client(api_key=os.getenv("VOYAGE_API_KEY"))
        self.db_path = db_path
        self.load_db()
```